A travel-planning assistant sends group fare requests to a partner system that replies in several minutes. The developer worries about holding an HTTP connection to Claude open that long and has started raising client timeouts.

Async tools on the Claude Messages API need no long connection. The application answers the fare call with `status: "running"`, and `claude-opus-5-6` can call the declared wait tool (`wait_20261101`) when it has nothing else to do or say. The application may then hold that call, which means leaving it unanswered for a while. The response has already returned, so nothing stays open.

When a call is running and `wait` is the response's only tool call, the hold lasts until the first of three events:

1. A running call has a result to send.
2. The user sends a message.
3. The time limit passes.

The application then answers `wait` in the next `user` message, along with any fares that have arrived.